An operations manager at a sheet-metal shop wants to get the plant's new AI tooling configured, but she doesn't know which server holds the nightly exports and would have to ask IT about half the details. In Claude for Manufacturing, Anthropic's reference-implementation plugin in the claude-plugins-official repository, she can start anyway by saying "set us up", "get started" or "configure the plugin". That triggers the `onboarding` skill. It tests which systems are reachable, finds the folder where scheduled exports land and confirms what each file is, pins down the shift pattern and where the production day starts, and learns what her plant calls things. Unknowns are deferred and never block setup, so "I'd have to ask" is a complete answer. She receives a list of anything still missing and the skills each gap limits. Later, "our shifts changed" or "we added a plant" calls the same skill.